**I wrote a subroutine library and want closed, proprietary apps to be able to link against it. Will the GPL allow that?**

The appendix of the GNU General Public License v3.0 (GPLv3) points you to a different license. It states that the GNU General Public License does not permit incorporating your program into proprietary programs. If your program is a subroutine library and you consider it more useful to permit linking proprietary applications with it, the appendix says to use the GNU Lesser General Public License instead. It asks that you first read https://www.gnu.org/licenses/why-not-lgpl.html. This paragraph closes the GPLv3 text that Anthropic's anthropics/skills repository reproduces in THIRD_PARTY_NOTICES.md for FFmpeg 7.0.2.